**`anthropic-efs-user-profile` label (Google Cloud KMS)**

`anthropic-efs-user-profile` is a label that a platform's customer adds when creating a Google Cloud KMS key for Enterprise Frontier Safeguards (EFS) on Claude Platform. Its value is the customer's user profile ID converted to lowercase. For example, the profile `uprof_011CZkZCu8hGbp5mYRQgUmz9` is written as `uprof_011czkzcu8hgbp5myrqgumz9`. The label is added at the step where the organization label is set, and it supplements that label. Afterward, the customer sends the platform the key's full resource name.